`server-side-fallback-2026-06-01` and `fallback-credit-2026-06-01` share a June date but differ in reach. Both remain listed beta headers for fallback credit, the Messages API beta that cuts the cost of resending a refused conversation to another Claude model. `fallback-credit-2026-06-01` is an option on every supported platform, Amazon Bedrock included. `server-side-fallback-2026-06-01` is an option on four only: the Claude API, Claude Platform on AWS, Claude Models on Google Cloud (Anthropic managed) and Microsoft Foundry.